Charging Claude Enterprise costs back to departments requires one spend figure per department. An admin could export rows for individual users and total them, but that step is avoidable when the organization's role-based access control (RBAC) groups correspond to its departments. Requesting the Claude Enterprise Analytics API cost report grouped by RBAC group yields the per-department amounts directly.